Because most companies have been both buyer and seller over time, the corporate-legal plugin from Anthropic's claude-for-legal repository separates a general default from the facts of a specific transaction. The side taken in a live deal is recorded when the interview is run with a per-deal flag:

```
/corporate-legal:cold-start-interview --new-deal
```

The house default comes from a buy-side, sell-side or both question asked during setup. Alongside it, Claude asks if the company acquires serially from a standard playbook and whether corporate development, legal, lead outside counsel or a mix runs its deals. These make up the deal posture step of the cold-start interview's M&A module.